An event ticketing company has a helper program that launches a job the moment the agent asks for it. A developer wants to reuse the program for a step that a manager signs off first, and asks whether it will work unchanged.

It should not be reused as is. In Claude Managed Agents (beta), each tool call has a permission outcome. A client that starts a custom tool as soon as the `agent.custom_tool_use` event arrives never checks that outcome, as in this Python SDK branch, where `deploy` is the company's own function:

```python
match event.type:
    case "agent.custom_tool_use" if event.name == "deploy":
        threading.Thread(target=deploy, args=(event.id, event.input)).start()
```

Such a client should be used only with tools on `always_allow`. That permission is the default for a custom tool created through the API, so the pattern suits tools left at the default, and not one that's been moved off it.